**Classifier refusals on the two Amazon Bedrock platforms**

Safety classifiers are checks that run on requests to Claude and on its responses. When a classifier declines a request, the Messages API returns a refusal: an HTTP 200 response with `stop_reason` set to `refusal` and either no answer or a partial one. Which models can return classifier refusals depends on the platform, and Amazon Bedrock counts as two platforms with separate lists.

The platform named simply Amazon Bedrock has classifier refusals in the Messages API, with status Available, on eight models: Claude Fable 5.1, Claude Mythos 5.1, Claude Fable 5, Claude Mythos 5, Claude Opus 5.5, Claude Opus 5, Claude Sonnet 5.5 and Claude Haiku 5.5.

Amazon Bedrock (bedrock-runtime) has a longer list of eleven, also Available through the Messages API: Claude Fable 5.2, Claude Mythos 5.2, Claude Fable 5.1, Claude Mythos 5.1, Claude Fable 5, Claude Opus 5.6, Claude Opus 5.5, Claude Opus 5, Claude Sonnet 5.6, Claude Sonnet 5.5 and Claude Haiku 5.5.

The longer list does not contain the shorter one. Four models appear only for bedrock-runtime: Claude Fable 5.2, Claude Mythos 5.2, Claude Opus 5.6 and Claude Sonnet 5.6. One model, Claude Mythos 5, appears only for Amazon Bedrock. The remaining seven models are shared.

Neither Bedrock platform lists Managed Agents for classifier refusals. Each has a Messages API entry and nothing else.